**Archive** is the option in an MCP tunnel's three-dot menu that permanently retires the tunnel in Claude Enterprise. When replacing a tunnel marked "This is a beta tunnel", an Owner opens the tunnel that has the old domain and selects it. No token cleanup comes beforehand, because such a tunnel has no connect tokens or setup tokens to revoke.